**New to this. I run the MCP Inspector on my Mac. Where do my OAuth tokens end up, and will I still have them after a restart?**

On a desktop Mac they go into Keychain, and they survive a restart. Unless `MCP_INSPECTOR_SECRET_STORE` selects a store directly, the MCP Inspector probes for the operating system's keychain and uses it when the probe succeeds. Entries are filed under the service name `mcp-inspector`.

The keychain depends on the platform: Keychain on macOS, Credential Manager on Windows, and the Secret Service on Linux (libsecret, such as GNOME Keyring or KWallet). Most desktop installs end up on this store. On Linux a Secret Service has to be running, otherwise the probe fails and the Inspector uses a fallback store.